**Q: My app answers questions from documents I upload to Claude. Is there a way to show people where each answer actually came from?**

Yes. Claude has a citations feature built for this. When you send documents along with a request and turn citations on, Claude reports exactly where in those documents it found the information it used. Your application can then put those locations in front of your users, so they see the specific source material behind an answer and don't have to take it on faith. The purpose is trust and transparency in an AI application: people can trace a claim back to the document you supplied. You switch it on in the document block by adding a `title` and setting `"citations": { "enabled": True }`.